Airwallex is a plugin listed in the Claude plugin marketplace, and Airwallex itself is named as its maker. The listing describes it as an Airwallex CLI (command-line interface) plugin for Claude. It provides skills in six areas: payments, billing, invoicing, beneficiary creation, card provisioning, and cashflow management.